The deal-tracker skill in Anthropic's investment-banking plugin (anthropics/financial-services) says its pipeline view, the overview of all deals, should show each deal's stage, size and likelihood. It describes that combination as useful for revenue forecasting. The skill also says to keep notes on feedback from buyers and investors, because patterns in that feedback inform strategy adjustments.